A museum's audio guide uses Claude to pick the next exhibit clip, and an engineer is adding timing markers to its streaming logs. He wants to label the point where the function call first shows up, and isn't sure what that moment represents.

The guide calls `claude-opus-5-6` through the Claude API with strict tool use, the `strict: true` setting that makes tool inputs follow a JSON Schema. For a strict call, the `tool_use` block, which holds the tool's name and input, starts once its first input is ready. An accurate label is therefore "first input ready." How much follows varies, since input can arrive one parameter at a time or all at once when the call ends. The marker isn't a cue to play audio: that waits for `message_stop` with stop reason `tool_use`.